# How to tidy HTTP dependencies for `anthropic` Python SDK 1.x

The HTTP layer of the `anthropic` Python SDK moved in 1.x from `httpx` to `httpx2`, its maintained fork. After the imports in your code are updated, go through the dependency manifest in this order.

1. **Check for direct imports of `httpx2`.** Installing `anthropic` 1.x brings `httpx2` along as a transitive dependency. If any of your own modules imports it, list it in the declared dependencies anyway, because direct imports should be declared.

2. **Write a specifier on the right version line.** Releases of `httpx2` are numbered from 2.0. Use `httpx2>=2.0`, or match the version that `anthropic` resolved. The command `pip index versions httpx2` lists the published versions. A specifier such as `>=0.27` belongs to the old package and must never be carried over.

3. **Decide whether `httpx` stays.** Keep the line if the project still calls other services with `httpx`. If the SDK was its only purpose, delete it.

4. **Look for `httpx-aiohttp`.** A project may pin that package solely to make `DefaultAioHttpClient()` work. In 1.x the aiohttp transport is part of the SDK, and the `aiohttp` extra pulls in nothing except `aiohttp`. A pin that existed only for that reason can go.

Here is a `requirements.txt` for a project that imports the HTTP library only to configure the SDK.

Before, omitting the 0.x `anthropic` line:

```
httpx>=0.27
httpx-aiohttp
```

After:

```
anthropic[aiohttp]>=1,<2
httpx2>=2.0
```